A pottery-supply shop is repurposing its seasonal gift-guide assistant. The developer's cleanup function loops over four text settings and tries to blank each one: the name, the description, the instructions and the model.

Only half of that loop can work. On a Claude Managed Agents (beta) update, `name`, `description`, `system` and `model` are each replaced by the value sent. `system` (the system prompt) and `description` can be cleared by passing `null`. Every agent needs a `name` and a `model`, so those two can be given new values but never emptied. In Python, null is `None`:

```python
updated_agent = client.beta.agents.update(
    agent.id,
    version=agent.version,
    name="Shop Assistant",
    system=None,
    description=None,
)
```

Other SDKs spell the null differently: `nil` in Ruby, `Optional.empty()` in Java, `param.Null[string]()` in Go and `Nullable::Null` in Rust. Simply omitting a field doesn't clear it, because omitted fields are preserved.